Jonas is writing the front end for a research assistant. The infrastructure team has not decided whether the agent will live on one VM, on a serverless host or in their cluster, and he does not want to rewrite his client after they choose.

He can start now. In the Claude Cookbook recipe "Hosting your agent", the Python Claude Agent SDK container exposes one HTTP contract, and all three tiers (Docker, Modal and Kubernetes) conform to it:

```
GET  /health                          → 200 {"status": "ok"}
POST /sessions/{session_id}/messages  → 200 text/event-stream of SDK messages
```

The first endpoint tells him the server is up. The second sends a message to a conversation named by `session_id`, and the reply arrives as a `text/event-stream` of SDK messages, so his client must read a stream. The server itself has no auth; that is a gateway's job.